Moving a live session to `claude-opus-4-6` and later returning it to Claude Code's default model takes two calls in the TypeScript Agent SDK, with no restart of the query. The session is created with a message stream as its prompt, since streaming input mode is required. One call supplies the model name and the other supplies `null`, which lands on the default model even if a settings file sets `model`. Both go through `applyFlagSettings()` on the object that `query()` returns.

```typescript
const q = query({ prompt: messageStream });
await q.applyFlagSettings({ model: "claude-opus-4-6" });
await q.applyFlagSettings({ model: null });
```